Three timestamps are needed to split one interval into two segments. The interval in question begins when nonconforming parts are found at or past a customer and closes when a request for quotation (RFQ) for an alternate source is issued. Root cause analysis, lasting perhaps days or weeks, falls inside it, which is why no single skill can own the figure. That escape-to-RFQ time is the headline metric of `supplier-escape-to-alternate-source` in Anthropic's Claude for Manufacturing plugin.